**Before we ship the PHP upgrade to Claude API version `2026-10-21`, what should I audit on our `$client->models` calls?**

Look at every `$client->models->list()` and `$client->models->retrieve()` call for two things. The first is a named `betas:` argument. Neither method takes it anymore, and passing it throws `Error: Unknown named parameter $betas`. Send beta headers through the beta namespace:

```php
// Before
$page = $client->models->list(betas: [$beta]);

// After
$page = $client->beta->models->list(betas: [$beta]);
```

The second is positional arguments. With `betas` removed from both signatures, `workspaceID` and `requestOptions` each come one place earlier, so adjust any call that passes them by position. Also expect `BetaModelInfo` from the beta methods instead of `ModelInfo`, and note that `Anthropic\Models\ModelRetrieveParams` and `Anthropic\Models\ModelListParams` have no `betas` property now.